Late on a Friday, a portfolio analyst launches an unattended competitor analysis on a drug he knows only by a code name from a slide. He wonders what happens if that name matches nothing.

In Anthropic's anthropics/life-sciences repository, the asset-comps skill covers this in its enumeration phase, which lists competitors. It tells Claude to begin by profiling the subject asset, the drug under analysis, from sources and not from memory. The profile holds the company, target, mechanism, stage in the indication and region, key clinical data and any stated development timeline. Tiering and every later comparison depend on it.

If the asset can't be identified, Claude is to stop and ask the user. On an unattended run like the analyst's, the instruction is to say why in `iteration_notes` in `progress.json` and end the run. That field is where he would look on Monday.